Output quality equal to that of larger models, at lower cost and with faster responses, is what the no-code platform Bubble found when it moved to Claude Sonnet 4.6. Inference costs fell while app generation quality held. Bubble tests such model upgrades for quality, latency and cost with an internal evaluation suite, which it created after leaving its previous provider for Claude.